**Four decisions behind Jamf's AI program**

Anthropic's case study shows Jamf, the Apple device management and security company, making four separate decisions when it brought Claude to its workforce.

**The model.** In Jamf's evaluation of enterprise AI platforms, Claude stood out for the quality and nuance of its responses on complex analytical work, long-form drafting and situations requiring careful reasoning. For use cases with large documents and technical content, the context window also proved significant.

**The API layer.** For embedded automation, Jamf picked Claude on Amazon Bedrock. Melissa Dunham, Jamf's Senior Director of Information Technology, said Bedrock fit naturally into the company's infrastructure and procurement frameworks, with "No new vendor relationships, no new procurement overhead." She added that it mapped cleanly to existing cloud security and compliance controls like SOC 2 and ISO-27001.

**The governance model.** Nick Benyo, Principal Solutions Architect on the Enterprise AI and Automation team, developed "One Framework, Three Roads." It keeps a single set of principles on data security, acceptable use and documentation, and provides three paths according to use case complexity. Because it is designed to be self-sorting, employees do not have to ask which process applies to them.

**The message.** The internal campaign is named "Work on What Matters." According to Dunham, it deliberately stays away from "efficiency" and "optimize," words she described as feeling corporate and cold, and prefers "focus on what only you can do" and "reclaim your time."